Asking a Claude Managed Agents session (beta) to summarize a README from the terminal takes no hand-written JSON. The message can be written as YAML and fed on stdin: a top-level `events:` list, one entry typed `user.message`, and inside it a `content:` list with a text block. The subcommand of Anthropic's `ant` CLI that reads this body is `ant beta:sessions:events send`, with the session ID passed to `--session-id`.

```sh
ant beta:sessions:events send --session-id "$SID" <<'YAML'
events:
  - type: user.message
    content:
      - type: text
        text: Summarize the repo README
YAML
```